A licensing manager at a toy maker is about to take rights to a cartoon character. He asks the legal team which details deserve attention in the permission itself, in the studio's promises, and in who pays if a third party sues.

The `ip-clause-review` skill in Anthropic's claude-for-legal `ip-legal` plugin lists what Claude examines in each of the three. For license grants, it reviews scope, exclusivity, territory, field of use, sublicensability, term, termination triggers, and royalty or fee structure. For IP warranties, it looks at non-infringement of third-party rights, authority to grant, and original work. For IP indemnities, it covers scope, cap, procedure and exclusions, namely user modifications, combinations and unauthorized use.

Each clause present gets its own block in the memo with a risk level and, if needed, a proposed redline. On the skill's severity scale, a narrow indemnity is an example of 🟠 High.